"Can you charge our new subsidiary from now on?" a customer asks the team behind a construction-estimating tool. The customer already pays for its Claude usage through the tool, and the developer needs a checklist.

Linked billing, in the Claude Platform OAuth beta, handles this by relinking. Begin when someone with the Admin or Billing role in the other Claude organization is ready, because requests that bill the customer are refused until the new approval's code is exchanged.

1. Unlink the customer, unless they already unlinked your app on their Linked platforms page.
2. Send them to approve again with the same user profile (`uprof_…`) and scope, and have the person approve for the other organization.
3. Store the new `connection_id` in place of the earlier one, plus the new OAuth tokens if you use them.

The profile then shows as **Linked** again, through the other organization.